# Questions and answers: attending Code with Claude: Extended Tokyo

*These answers reflect what Anthropic stated about Code with Claude: Extended Tokyo, scheduled for 11 June 2026.*

**Did it cost anything to attend?**
No. Anthropic said that in-person attendance was free.

**How were places allocated?**
Anthropic said that space was limited. Given the demand for in-person attendance at Code with Claude, invites to Code with Claude: Extended were made to existing applicants.

**Was a livestream planned?**
None was planned. Anthropic stated that Code with Claude: Extended would not be livestreamed. It also said that the sessions would be recorded and made publicly available after the event.

**Who is Code with Claude designed for?**
Anthropic designs Code with Claude for software developers, engineers and technical leaders who are building with AI. No single level of experience is assumed: the company says that newcomers who are just getting started with Claude and experienced builders will both find sessions tailored to their level. The Extended day in Tokyo was meant just for independent developers and early-stage founders.

**How did Anthropic explain the difference between the two events?**
It used a pair of sentences: "Code with Claude is where you hear what's new. Extended is where you see it in the wild."